Claude Code telemetry events travel over OpenTelemetry logs/events, separately from metrics, which go out as time series through the metrics protocol. A team that wants events in its backend therefore has to configure the logs exporter, and the variable for that is `OTEL_LOGS_EXPORTER`. Submitting a prompt and looking for `claude_code.user_prompt` verifies a logs-only setup.

```bash
export CLAUDE_CODE_ENABLE_TELEMETRY=1
export OTEL_LOGS_EXPORTER=otlp
export OTEL_EXPORTER_OTLP_PROTOCOL=grpc
export OTEL_EXPORTER_OTLP_ENDPOINT=http://localhost:4317
claude
```